**Q: I assumed `/apollo:enrich-lead` was a single lookup that prints a result and stops. Is that all it does?**

No. The enrich-lead skill in the partner-built Apollo plugin for Claude Code and Cowork lays out five steps, and the person lookup is only the second:

1. Parse the input, pulling out whatever identifiers the user gave.
2. Enrich the person, which means retrieving their details from Apollo.
3. Enrich their company.
4. Present the contact card.
5. Offer next actions.

The skill therefore covers both the individual and the employer, and it does not end at the card. Its final step has Claude ask the user what to do with the lead, such as saving it to Apollo.